**`setting_sources=[]` in the Python Agent SDK**

`setting_sources` is a field of `ClaudeAgentOptions` in the Python Agent SDK. Given an empty list, it makes the run self-contained: neither user nor project Claude Code settings are loaded. The Claude Cookbook example on dynamic workflows, published July 22, 2026, passes the empty list alongside its working directory, model and tool allowlist.

```python
options = ClaudeAgentOptions(
    cwd=str(WORKSPACE),
    model=MODEL,
    setting_sources=[],  # don't load user/project Claude Code settings
)
```